Two engineers at a logistics firm each want Claude to be able to call their shipment-lookup function. Tomás works in Python and Wen works in TypeScript, and they wonder whether they must learn two different designs.

The design is the same in both languages of the Claude Agent SDK. A function that Claude can call is a custom tool. Tomás defines it with the `@tool` decorator in Python, and Wen defines it with the `tool()` helper in TypeScript. Either way, four parts make up the tool:

1. A name, the unique identifier Claude uses to call the tool.
2. A description of what the tool does.
3. An input schema, which declares the arguments the tool accepts.
4. A handler, the async function that runs when Claude calls the tool.

Their schemas look different: Tomás can use a dict that maps names to types, while Wen uses a Zod schema.